Priya builds firmware tools on a Linux workstation and runs Claude Code with the sandbox on, so commands reach only the sites and folders she allows. A build kept failing, and she couldn't tell what had been refused. She had also allowed an output folder, yet commands still couldn't write to it. That folder was reached through a symlink to a second disk.

Claude Code 2.1.359, released January 5, 2027, addressed both symptoms. On Linux, it added the list of requests that the sandbox blocked to the transcript view, so Priya can open the transcript and read what was stopped. The same release added a warning for when sandboxed commands can't write to a folder you allowed because it's reached through a symlink. That warning names the cause of her write failure. She can run `claude --version` to see which version she has installed.